Access to the feature is one thing to check when webhook management requests return a `404`. An organization with HIPAA readiness enabled gets that status, and so does one for which Anthropic hasn't turned the feature on. An organization without HIPAA readiness that can use customer-managed encryption keys already has it, and any other organization without HIPAA readiness requests access from its Anthropic account team. A `webhook_endpoint_id` that matches no endpoint in the organization gives the same status. The feature is organization webhooks, in beta on the Claude API.